**My Python job sends the same handbook PDF to Claude again for every question on a list. What's the better pattern?**

Upload it once to the Files API, reuse the `file_id` in a separate Messages API call per question, then delete the file.

```python
uploaded = client.files.upload(
    file=("handbook.pdf", open("handbook.pdf", "rb"), "application/pdf"),
)

for question in ["What is the leave policy?", "How are expenses approved?"]:
    response = client.messages.create(
        model="claude-opus-5-6",
        max_tokens=16000,
        messages=[{
            "role": "user",
            "content": [
                {"type": "text", "text": question},
                {
                    "type": "document",
                    "source": {"type": "file", "file_id": uploaded.id}
                }
            ]
        }],
    )
    print(next((b.text for b in response.content if b.type == "text"), ""))

client.files.delete(uploaded.id)
```

This avoids re-uploading the document for each request. Upload and delete are free, but content used in messages is billed as input tokens. You need Python SDK 0.124.0 or later and no beta header. The Files API isn't available on Amazon Bedrock or Google Vertex AI.